**Briefing for frontend authors: the commerce-agents event stream**

A host that renders an agent from anthropics/commerce-agents consumes a stream of events. The docstring of `commerce_common/streaming.py` holds the event list, and `to_sse` frames each event. A host ignores any type that it does not know.

| Event | What it delivers |
|---|---|
| `ui` | one enriched component, meaning one whose facts the server has joined in |
| `ui_partial` | the same component while its call is still streaming |
| `cart_update` | the whole cart, after a cart write |
| `change_update` | a change record, after it moved |
| `tool_call` | a `label` for the person waiting, when the model supplied one |
| `tool_result` | a `status` of `ok`, `error`, or `blocked` |

Ordering and identity come from `outcome_events` in `commerce_common/turn.py`. It stamps every `ui` event with the id of its call, under the name `stream_id`, and then sends the `tool_result`.

The `label` begins as a tool argument. Any tool other than a presentation tool may take `status` as its first argument, added by `with_status` in `commerce_common/execution.py`. The field is bare, and the prompt describes it once through `status_rule`. Its value is a few words for the waiting person. Before the call runs the executor drops it, the runtime emits it as the `label` of the `tool_call` event, and the web layer displays it as the activity line. This argument is distinct from the `status` on a `tool_result`.

Two paths differ from this picture. The MCP servers build their tools with no `status` argument. The Agent SDK runtimes share the executor, yet they hand back the payloads together in `result.ui` after the turn.